**Questions and answers: turning Claude's effort setting down for speed**

*Does a lower effort level make a Claude model generate text faster?*

Not in tokens per second. On the Claude API, output speed stays about where it was when effort drops. Each call finishes sooner because the model produces fewer tokens, and the price of that is some capability.

*Which tokens does effort govern? Only thinking?*

It governs all that the model spends: thinking, reply text and tool calls. How the spending divides among the three differs by model, so the split observed on one Claude model should not be assumed for another.

*My application is an agent that calls the API in a loop. Is the effect just shorter calls?*

Usually there is a second effect. In a loop, changing effort tends to change how many calls the task takes as well as how long each one lasts.

*Can I omit effort and rely on the default?*

Set it explicitly. Claude models do not share one default level, so a request that leaves effort out can run at a different level once the model name changes.

*Which levels should I try?*

Try those that the model accepts together with the `thinking` setting that your code sends, and leave out the rest. Within that set, include levels above the model's default along with those below it.

*How do I know that the capability I gave up was affordable?*

Run the levels against an eval, meaning a set of your own tasks with a way to score the results. The guidance above gives the direction of each effect. Its size in seconds depends on the model, the workload, traffic load, time of day and the network.